A team that wants to delegate a feature or a fix and have it carried through tested implementation is describing what Factory calls shipping end-to-end work. A team that wants automation across the software development lifecycle (SDLC), starting at planning and coding and reaching review, incidents and more, is describing a second use of the same product. Both are claims made in the Claude Marketplace listing for Factory, the autonomous software engineering platform powered by Claude.